**Is stdout logging forbidden in every MCP server?**

*Q: A teammate told me that MCP servers can never log to standard output, full stop. Ours is an HTTP-based server written in TypeScript. Do I really have to strip out all of our stdout logging?*

No, you can keep it. Your teammate's rule is real but narrower than stated. In an HTTP-based Model Context Protocol (MCP) server, logging to standard output (stdout) is fine, because it doesn't interfere with HTTP responses.

The prohibition covers STDIO-based servers. There, writing to stdout corrupts the JSON-RPC messages and breaks the server, so `console.log()` must never be used. If you also write a STDIO server in TypeScript, log from it with `console.error()`, which goes to stderr, or with a library that writes to stderr or files.